To learn which plugins in a marketplace have problems, a Claude Enterprise administrator reads two lists in the report from the Plugins API's Validate Plugin Marketplace Archive endpoint, each identifying plugins by the name declared in `marketplace.json`. Plugins that a claude.ai synchronization would skip entirely get one entry each in `plugin_errors`. Plugins that have warnings get one entry each, made of a `name` string and a `warnings` array, in `plugin_warnings`.

```json
"plugin_errors": [
  {
    "error": "error",
    "error_code": "marketplace_sync_plugin_missing_manifest",
    "name": "name"
  }
]
```